`data.deployment_run_id` is the field of a `deployment_run.*` webhook event that carries the run ID in Claude Managed Agents (beta header `managed-agents-2026-04-01`). The ID points to a deployment run, the record of one trigger attempt of a deployment. Passing it to the Python SDK's retrieve method returns the full record:

```python
# run_id is the value of data.deployment_run_id in the webhook event
run = client.beta.deployment_runs.retrieve(run_id)
print(run.created_at, run.session_id or run.error.type)
```

These webhook events cover scheduled runs. Manual runs do not emit them.